**Q: Omega Point connector in Claude: can it work with same-day data on my book? I believe it has an intraday view.**

It does. One of the capabilities Omega Point lists for its Claude connector is intraday positioning, which lets you explore exposures and P&L drivers, meaning the things behind your profit and loss, using the latest intraday update. The data you are looking at is whatever the most recent intraday update holds. You ask Claude in plain language, and Omega Point says the connector's analytics are grounded in your live positions and today's market rather than the model's best guess.